Kwame, a platform engineer, has three changes queued for a Claude Code slash command he distributes: a bug fix, a new optional flag, and a change that will break existing usage. He is unsure how to number each release and what he owes users each time.

The version strategy in the marketplace-considerations reference of the plugin-dev plugin's command-development skill sorts changes into three levels. A major version (X.0.0) carries breaking changes; the author documents all of them, provides a migration guide and supports the old version briefly. A minor version (x.Y.0) adds new features that stay backward compatible; the author announces them and updates the examples. A patch (x.y.Z) fixes bugs with no user-facing changes; the author updates the changelog, and security fixes are prioritized.

Kwame's bug fix is a patch, the optional flag is a minor release, and the breaking change is a major release needing a migration guide.